Type mismatch errors appear the moment a wedding photography booking app, written in Go, passes its opening question to the automatic tool loop. The developer built the message without any `Beta` types, and the `Messages` field refuses it.

The tool runner in the Anthropic Go SDK is a beta feature, and the messages passed to it use Beta-namespace types. The slice is a `[]anthropic.BetaMessageParam`, the user turn comes from `anthropic.NewBetaUserMessage`, and its text comes from `anthropic.NewBetaTextBlock`:

```go
params := anthropic.BetaMessageNewParams{
    Model:     "claude-opus-5-6",
    MaxTokens: 16000,
    Messages: []anthropic.BetaMessageParam{
        anthropic.NewBetaUserMessage(anthropic.NewBetaTextBlock("What's the weather in Paris?")),
    },
}
```

All three names carry `Beta`. The finished `params` value goes into the `BetaMessageNewParams` field of `anthropic.BetaToolRunnerParams`, which is the second argument to `client.Beta.Messages.NewToolRunner`.